**We run three self-hosted Claude Managed Agents servers. Is the cap of 64 event streams shared among them, and does each thread get its own allowance?**

The answer to both is no. `limits.max_streams_per_session` (`CMA_LIMITS__MAX_STREAMS_PER_SESSION`, default `64`) is counted on each server separately, so every one of your three servers applies the limit to the streams that clients have open on it.

On a given server, the count covers one session and its threads together. A stream for the session and a stream for one of its threads both draw on the same 64. Once the limit is reached, a client that opens another stream gets a `429` error. You can raise the number in the settings file, or set it to `0` to have no limit.